**Counting lost `thinking` blocks doesn't convince my manager. Can the `claude-api` skill show an effect on quality or token usage?**

Yes, on one condition: your project must have an eval. When it does, `/claude-api preserved-thinking-migration` in Claude Code adds a comparison of scores and token usage with dropped `thinking` blocks and without them. Under preserved thinking, a block is valid only while the `system` prompt, `tools`, and messages before it are unchanged, and this comparison shows what losing blocks does to your own results. The standard steps don't depend on an eval: they report which conversations lose blocks, at which turn, and why, along with counts before and after each cause is fixed.